A logistics analyst produces a monthly report with Claude, and a few checks on it must come out the same way every time. He has already written them as clearly as he can and wants something firmer than wording.

Anthropic's "The Complete Guide to Building Skills for Claude" offers an advanced technique for critical validations: consider bundling a script with the skill that performs the checks programmatically, rather than relying on language instructions. Its reason is brief: "Code is deterministic; language interpretation isn't." It points to the Office skills for examples of this pattern.

The guide's report-generation example shows how a skill's instructions can call for such a script:

```
### Quality Check
1. Run validation script: `scripts/check_report.py`
```

The analyst moves his critical checks into a script, bundles it with the skill, and has the instructions run it at the checking step.